Priya, a backend developer, asked Claude Code to refactor a payments module. While Claude is in the middle of running tool calls, she remembers that the old function names must stay. She has been parking such notes in a scratch file until Claude finishes.

Claude Code's message queue replaces the scratch file. She types the note and presses `Enter` while Claude works, and Claude Code queues it instead of interrupting the turn. Because Claude is running tool calls, the message reaches Claude as soon as those calls finish, within the same turn. If the turn ends with messages still waiting, Claude Code sends them in the order she typed them, with no further key press.

This timing applies to messages. Queued commands and `!` shell commands are held until the turn ends.